# Release checklist for externally hosted plugins in a Claude Code marketplace

Use this list before publishing `marketplace.json` entries whose plugins are fetched from outside the marketplace repository.

**Each type name is valid for a plugin.** An entry's `source` may use `git-subdir`, `archive`, or `command`, which exist only as plugin sources, or `url`, `github`, or `npm`, which also exist as marketplace sources (the objects that locate the marketplace file). Reject `git`, a marketplace-only type. Remember that a plugin's `url` type points at a git repository, whereas a marketplace's `url` type links directly to a `marketplace.json` file.

**Zip files use `archive`.** This type takes `url` and `sha256` and downloads the zip over HTTPS.

**`command` entries have been reviewed.** Claude Code runs the command on the user's machine and uses the directory it prints. The fields are `command`, `timeout`, and `mode`.

**`"strict": false` entries do not clash with the plugin's manifest.** An entry needs this setting when it uses `headersHelper`, the command that prints archive-download headers (Claude Code v2.1.238 or later). If the plugin ships `plugin.json`, such an entry must declare none of `commands`, `agents`, `skills`, `hooks`, `outputStyles`, or `themes`. Otherwise loading fails with `Plugin <name> has conflicting manifests: both plugin.json and marketplace entry specify components`. With none declared, `plugin.json` is simply the manifest.

**Pinned commits survive branch cleanup.** For git-based entries that set both `ref` and `sha`, most hosts, including GitHub, GitLab, and Bitbucket, still install after the `ref` branch or tag is deleted, as long as the repository can reach the commit. Servers without fetch-by-SHA support, such as AWS CodeCommit, need the `ref` to remain, with the pinned commit reachable from it.